**Blocking access to other sessions without losing project chats**

A project chat is where Claude starts a thread for each piece of a project's work. Administrators of Claude Desktop on third-party (3P) lose it if they disable the pair `mcp__session_info__list_sessions` and `mcp__session_info__read_transcript`. A single alternative entry preserves it. From version 20.3155.0, that entry stops the search, the list of tasks, and a chat's opening of other sessions' live artifacts, designs, and slide decks; on older versions only the search stops. Put this name in `disabledBuiltinTools` instead of the pair:

```json
[
  "mcp__session_info__conversation_search"
]
```